**Bringing an existing Claude Tag channel under Terraform without losing settings**

*Q: Our Slack channel already has Claude settings we like. How do I adopt it in Terraform, and do I use the C0... channel ID?*

Import it, and use a different ID. The import takes the channel's `slch_` ID, Claude Tag's identifier, which isn't Slack's own channel ID. Find that ID, then add an `import` block in place of a hand-written resource block:

```hcl
import {
  to = anthropic_beta_claude_tag_slack_channel.incidents
  id = "slch_011CZkZmRt4vNq8sHbYw2KdX"
}
```

Next, `terraform plan -generate-config-out=channel.tf` writes a resource block containing the stored settings, which you review and apply. Importing this way preserves what the channel already has. It uses Anthropic's Terraform provider and the Claude Tag API (beta, Claude Enterprise only).